An agent built on the Claude Agent SDK can call a tool that never appeared in its `allowed_tools` list and have the call approved with no prompt. That happens under the permission mode that gives Claude full system access and approves tool uses automatically, holding back the actions that no mode auto-approves. The mode is `bypassPermissions`. It belongs only in a controlled environment in which every operation Claude could perform is one you trust.